**The knowledge base of a Claude project: adding content**

A Claude project's knowledge base accepts content in two ways: uploading files (PDFs, documents, CSVs or text files) or connecting to Google Drive. Claude processes whatever is added and uses it as context across all chats within that project. For example, a person creating new brand guidelines for a client can upload the client's existing branded materials, and Claude will reference them in its responses.